**Two machines, and which one gets the secret**

A self-hosted sandbox setup for Claude Managed Agents (beta, on the Claude API) involves a worker host, where agent tool calls execute, and your own machine, where you start sessions and check queue stats through an SDK or the `ant` CLI. A credential stored on the first is exposed, since the agent's tool calls could read it. For that reason the credential behind session creation and stats, the Claude API key, belongs on your own machine and off the worker host.